`customize.meetingInfo` is an array passed to `client.init()` in Zoom Meeting SDK Web Component View, and it sets which meeting information is displayed. Each entry is a string. The Component View skill in the partner-built Zoom plugin, from Anthropic's knowledge-work-plugins repository, shows an example with nine values.

```javascript
await client.init({
  zoomAppRoot: element,
  customize: {
    meetingInfo: [
      'topic',
      'host',
      'mn',
      'pwd',
      'telPwd',
      'invite',
      'participant',
      'dc',
      'enctype'
    ]
  }
});
```